Marcus sells to manufacturing companies and has a first call with a prospect on Thursday. He wants to walk in knowing what the prospect's industry is going through and what the company is likely worried about.

Anthropic named this kind of preparation among the popular ways to use Claude with web search, the feature that lets Claude search the internet for current information. In its March 2025 announcement, Anthropic said sales teams can analyze industry trends to learn prospects' key initiatives and pain points. According to Anthropic, that knowledge supports informed conversations with prospects, which can transform account planning and drive higher win rates. For Marcus, the approach is to ask Claude about trends in the prospect's industry before the call and bring what he learns into his account plan.